After swapping encryption keys for a language-tutoring app on Google Cloud's Agent Platform, a site reliability engineer set a calendar reminder to disable the old key in a month. The date was a guess.

Enterprise Frontier Safeguards (EFS), the beta feature that stores encrypted copies of covered Claude prompts and responses, provides the real date. The engineer retrieves the project's data controls through the data controls API, which is in beta and is called on the Claude API. An old Cloud KMS key shows up in `retired_keys`, and an old Cloud Storage bucket shows up in `retired_buckets`. It must be kept until the `expires_at` time listed there.

The move happens only after EFS stops using the key or bucket for new data. If the old key isn't listed yet, the engineer keeps it working, checks again later, and replaces the guessed reminder with `expires_at`.